# From Claude Opus 4.6 to Claude Opus 5

Four successive Opus models on the Claude API share a context window of 1M tokens but differ in which request parameters they accept and how they are operated.

Claude Opus 4.6 is an older Opus. It supports adaptive thinking, which is the recommended mode for it, and it can produce up to 128K output tokens. Large outputs from Claude Opus 4.6 require streaming.

Claude Opus 4.7 narrowed the API surface. Adaptive thinking is its only thinking mode, and both the sampling parameters and `budget_tokens`, the manual thinking budget, are removed.

Claude Opus 4.8, the most capable model in the Opus 4 series, kept the Claude Opus 4.7 surface unchanged. An application moving from 4.7 to 4.8 swaps the model ID to `claude-opus-4-8` and re-tunes its prompts, and it meets no new breaking changes. The 1M window on Claude Opus 4.8 is billed at standard API pricing, without a long-context premium.

Claude Opus 5 is aimed at complex agentic coding and enterprise work. It is a drop-in upgrade from Claude Opus 4.8 at the same price, $5 per million input tokens and $25 per million output tokens. That is half the cost of Claude Fable 5.1, although the Fable models remain the highest-capability tier. Its 1M context window is both the default and the maximum, and its output limit is 128K tokens. Three operational details matter when deploying Claude Opus 5:

- The minimum prompt length for prompt caching is 512 tokens, down from 1024 on Claude Opus 4.8.
- Fast mode is offered on the Claude API only.
- Rate limits come from a bucket separate from the combined Opus 4.x pool.